Streamable HTTP and stdio are the two main transports supported by v1 of the MCP TypeScript SDK, according to the mcp-builder skill's Node/TypeScript guide in anthropics/skills, which is meant only for projects already on v1. A transport is the mechanism that the server connects through. Streamable HTTP is recommended for remote servers: web services, remote access and multiple clients. Stdio is for local integrations: command-line tools, local development and subprocess integration.